**`type: "enabled"` with `budget_tokens`: the fixed-budget form**

`thinking: {type: "enabled", budget_tokens: N}` turns on extended thinking with a fixed budget of N tokens. The Claude API uses this form for older Claude models, while Opus 4.6+, Sonnet 4.6+ and Fable / Mythos 5/5.1/5.2 use adaptive thinking. N has two bounds: it cannot be below 1024, and it must be smaller than the request's `max_tokens`. These TypeScript request fields satisfy both:

```typescript
max_tokens: 16000,
thinking: { type: "enabled", budget_tokens: 8000 },
```